The Warp team's guidance on wrong feedback starts from assuming it will happen. In a self-improving agent, where human comments on output are turned into edits to the agent's skill file, Warp advises against letting the agent accept feedback blindly. It names three safeguards: give the agent context to sanity-check feedback, filter whose input counts, and keep a human in the loop at either the filtering stage or the final-review stage.